# Troubleshooting: an answer from the Claude API looks wrong

**Symptom.** A response from Claude contains a statement that seems false, or one that contradicts the context in the prompt.

**Likely cause.** This may be a hallucination, the term for model output that is factually incorrect or inconsistent with the given context. Even highly advanced language models such as Claude produce it at times, and it can weaken the reliability of whatever is built on them.

**Check 1: read the reasoning.** Use thinking with `display: "summarized"`, and look through the summarized reasoning that appears in the `thinking` blocks. The technique is called chain-of-thought verification. It can expose a flawed logical step or a bad assumption behind the suspicious answer.

**Check 2: repeat the request.** Send the identical prompt several times and lay the outputs side by side, a method known as Best-of-N verification. If one run says a report projects growth and another says it projects decline, the disagreement could point to a hallucination.

**Check 3: ask Claude to revisit its output.** Feed the earlier response into a follow-up prompt and request verification or expansion of its statements. Such iterative refinement can both surface inconsistencies and correct them.

```text
Here is your earlier summary. Verify each statement in it against the report, and correct anything that is inconsistent.
<summary>
{{SUMMARY}}
</summary>
<report>
{{REPORT}}
</report>
```

In this prompt, `{{SUMMARY}}` holds Claude's previous output and `{{REPORT}}` holds the original document.

**What the checks don't establish.** Passing all three is no proof of correctness. Hallucination-reduction techniques help significantly without removing the problem altogether, so critical information still needs validation, especially for high-stakes decisions.